**Q: What did I legally agree to just by entering the Claude 4 Invite Sweepstakes?**

Entering the 2025 Claude 4 Invite Sweepstakes meant accepting its Official Rules and treating the decisions of Anthropic, PBC as final in all matters. You also waived all right to, and held Anthropic harmless from, any claim, liability, loss, damage or expense connected with participating or with the acceptance, use or misuse of a prize. The waiver included punitive, incidental and consequential damages as well as attorneys' fees. One exception was spelled out: some jurisdictions do not allow liability for incidental or consequential damages to be limited or excluded, so the limitation may not apply to you.